**Pairing session: making tools strict while conversations are still open**

Two developers are porting a Python travel bot from Claude Opus 5 to Claude Opus 5.6.

**Ines:** The forced `get_weather` call is gone. I name the tool in the prompt now.

```python
client.messages.create(
    model="claude-opus-5-6",
    max_tokens=1024,
    tools=[{**tool, "strict": True} for tool in tools],
    tool_choice={"type": "auto"},
    messages=[{"role": "user", "content": "What is the weather in Paris? Use the get_weather tool."}],
)
```

**Tom:** That marks everything strict. Keep `strict: true` for custom tools whose `input_schema` meets the JSON Schema limitations, such as `additionalProperties: false` on all objects. It's also a changed tool definition. When a thinking block is sent back, Claude Opus 5.6 runs a prefix check that the system prompt, tools, and messages before it are unchanged.

**Ines:** Do our open conversations fail it?

**Tom:** From Claude Opus 5, an edit can fail only after the conversation has blocks from a model with preserved thinking, such as Claude Opus 5.6. That also holds for Claude Opus 4.8, 4.7, 4.6, 4.5, 4.1, and Claude Sonnet 5. From Claude Opus 5.5, Claude Sonnet 5.5, or Claude Sonnet 5.6, pre-switch blocks count too.

**Ines:** What if one would fail and the edit is unavoidable?

**Tom:** Let it finish on the current model without the migration changes, or have the API drop the failing blocks. Dropping needs the header `anthropic-beta: thinking-binding-controls-2026-08-01` plus this setting, on each request left in that conversation:

```json
{
  "thinking": {
    "type": "adaptive",
    "block_binding": { "prefix_mismatch_behavior": "drop_block" }
  }
}
```

`block_binding` goes beside `display` if you set one. The request succeeds but loses the reasoning in those blocks, and output tokens can rise, so it's a stopgap.